**Step by step, how does someone with only the organization user role get a key for calling Claude?**

They need a workspace where they are a Workspace Developer, Workspace Limited Developer, or Workspace Admin. With the organization user role, a Developer API key can be created only in such a workspace. The steps in the Claude Console are:

1. Open the API keys page (`platform.claude.com/keys/api-keys`) and click **Create key**.
2. If the dialog first offers other ways to connect, click **Somewhere else**.
3. Set **Scope** to the workspace where they hold one of those roles.

Someone who has none of those roles in any workspace should ask an organization admin, who can change their role.